**Q: In my srt-proxy decider I treat any request with no `sni` field as plain HTTP. That's safe, isn't it?**

No, a missing `sni` is not proof of plain HTTP. The `req` frame that Anthropic Sandbox Runtime's `srt-proxy` sends to the decider carries `sni` only for a request inside a terminated tunnel whose client sent a server name. When it is absent, the request is either plain HTTP or TLS from a client that sent no server name, for example one that connected by IP address. The frame has no scheme field, so only `port` can tell those two cases apart. The field is left out in these cases and is never sent empty.